**Uninstalling a project-enabled security-guidance plugin**

The security-guidance plugin can be enabled for a Claude Code project through the checked-in `.claude/settings.json`. Uninstalling it from `/plugin` in that situation leaves the shared file unedited and writes an override to the user's `.claude/settings.local.json`. The plugin's vulnerability reviews then stay off for that user, and teammates are unaffected. The uninstall dialog has a second option, which uninstalls the plugin for everyone by removing it from the shared `.claude/settings.json`.